Claude can build an investment analysis as a working Excel financial model. It connects to the user's data sources, such as financial research platforms linked through connectors, pulls the relevant data and generates the model from the deal parameters the user supplies. The user's part is to review the assumptions and make edits directly in Excel, where the formulas remain intact. This replaces building the model from scratch.